Covered Models, the Claude models that require data retention, can run under a software vendor's Legacy zero data retention (Legacy ZDR) for a company that Anthropic approved through that vendor's link. The use must be internal to the company. The vendor must have Legacy ZDR and must have finished its own steps with Anthropic. This data retention exemption doesn't reach Cyber Verification Program requests, although that program can be combined with Enterprise Frontier Safeguards (EFS), which is in beta.